**Decision guide: which connector serves which engineering question in Claude Cowork**

An "Ask the Company" agent in Claude Cowork answers engineers' questions from company systems. Each system is reached by a connector that you add, one per tool, with permissions and access under your control. Start from the questions your engineers ask, then pick the tools to match.

| Kind of question | Tool | What Claude does there |
|---|---|---|
| Something already documented | Confluence | Searches the wiki and runbooks for the documented answer first |
| "How does X work" or "who owns X" | GitHub | Reads code, READMEs and CODEOWNERS |
| "How many" or "why did the metric move" | Snowflake (optional) | Queries the warehouse |

**If you want Confluence,** connect the Atlassian connector. It is the route to Confluence, and it covers Jira as well.

**If your engineers ask about behavior or ownership,** add the GitHub connector so that Claude can read the implementation and the CODEOWNERS files.

**If they ask about counts and metric changes,** add the Snowflake connector. This one is optional in the setup.

The same sorting by question type helps when you write the prompt that builds the agent. Give Claude one example of each type: a how-to such as "how do I get a staging API key," an ownership lookup such as "what owns the orders table," and a question about why a metric moved, such as "why did deploys slow down last month." Those three together cover the types of question that engineers really bring.